"Too many jobs at once" is an alert that a patent-search tool's developer built and has never seen fire, even on days when the agent plainly asked for more bulk jobs than it got. The check inspects only the final outcome of each finished job.

In Claude Managed Agents (beta), those bulk jobs are dynamic workflow runs, and the final outcome is the `result` on `workflow_run.status_ended`. The error type `max_workflow_runs_error` never shows up in that event's `result.error`. A start refused at the limit of open runs (10 by default) creates no run, so nothing exists that could end.

The only event carrying this type is `workflow_run.error`, where `workflow_run_id` is `null`. The check belongs in that event's handler, shown here in Python on the parsed payload:

```python
def on_workflow_run_error(event):
    if event["error"]["type"] == "max_workflow_runs_error":
        print("Start refused: limit of open runs reached")
```